# How to build the Okta SAML app for Claude

These steps create the Okta application that handles single sign-on (SSO) to Claude for a Team plan, an Enterprise plan, or a Console organization with a parent organization. Start the WorkOS setup flow, the SSO setup flow in Claude's Identity and access settings, and keep it open, because it supplies two of the values below and receives a file at the end.

**Create the application**

1. Open the Okta Admin console and go to **Applications → Applications → Create App Integration**.
2. Pick the SSO method. "SAML 2.0" is recommended, and "OIDC" is the other option. The remaining steps follow the SAML path.
3. Enter "Claude" as the app name and click "Next."

**Fill in the Configure SAML tab**

4. Paste the ACS URL from the WorkOS setup flow into **Single sign-on URL (ACS URL)**.
5. Paste the Entity ID from the same flow into **Audience URI (Entity ID)**.
6. Set **Name ID format** to EmailAddress and **Application username** to Email.

**Add the attributes**

7. Under **Attribute Statements**, add one with the name `email` and the value `user.email`.
8. Check whether your organization uses group mappings, which tie Okta groups to Claude roles or seat types. They are in use when JIT (just-in-time) or SCIM provisioning has **Enable group mappings** turned on. If so, also add a Group Attribute Statement named "groups", and write its filter so that it includes every Okta group you map to a Claude role or seat type. Leaving it out means sign-ins carry no group information, and users can't be assigned a mapped role.

**Send Okta's metadata to Claude**

9. Download the **Identity Provider metadata** XML from Okta.
10. Upload that XML in the WorkOS setup flow when it prompts you.